Anthropic's migration kit is meant for teams that have built an agent in Claude Platform with multiple subagents, meaning separate agents with their own context windows, tools and instructions. It helps show which of those subagents may make sense to fold into the main agent loop. The kit runs a guided workflow that identifies the agent's patterns, evaluates alternatives and verifies the best approach. A demo is included, and it can be tried on a mock system before the kit is run on a real agent.